When a brand's look changes, the design system stored in standalone Claude Design at claude.ai/design can be updated through a conversation with Claude. The chat interface for those edits appears on the left side of the window. Getting there takes two clicks from Claude Design organization settings: first "Open" beside the design system in question, then "Remix" in the upper right corner.